An install figure of 114,856 appeared on one claude.com marketplace listing, alongside a description of agents specializing in comments, tests, error handling, type design, code quality and code simplification. The plugin with that number of installs was the PR Review Toolkit.